An interface that shows a "finding tools" status during a Claude API stream needs to detect the moment a catalog search begins. The sign is a `content_block_start` event holding a `server_tool_use` block with an `srvtoolu_` ID and a name like `tool_search_tool_regex`, which marks a call to the tool search tool. The text being searched for then streams as an `input_json_delta`:

```sse
event: content_block_delta
data: {"type": "content_block_delta", "index": 1, "delta": {"type": "input_json_delta", "partial_json": "{\"pattern\":\"weather\"}"}}
```

Here `partial_json` holds `{"pattern":"weather"}`.